# How the Claude API prices a tool use request

Tool use, also called function calling, lets Claude call functions during a Claude API request. A request that uses tools is billed on three components. The first is the total number of input tokens sent to the model, and that total includes everything in the `tools` parameter. The second is the number of output tokens the model generates. The third applies only to server-side tools, which run on Anthropic's infrastructure: they can add usage-based charges.

Where a tool runs therefore decides whether the third component can appear. A client-side tool, such as a function you define or the Anthropic-schema `bash` tool, executes in your own application, and the request is priced the same as any other Claude API request. A server-side tool can cost more according to how it is used. Web search, for example, charges per search performed, and the code execution tool also adds usage-based charges on top of tokens.

Tool use increases token counts in three places:

* The `tools` parameter, which holds tool names, descriptions and schemas.
* `tool_use` content blocks, which carry Claude's calls and appear in both requests and responses.
* `tool_result` content blocks, which your application sends in requests to return a tool's output.

After the request completes, the response reports input and output token counts in its `usage` metrics, exactly as it does for a request without tools. Those counts cover the token side of the bill, and any usage-based charge from a server tool comes in addition to them.